An alert that compares one day's security control results with the next day's should not label every difference as a configuration edit. The passing of an end date can alter a result, and so can Anthropic changing the value that it recommends for a control. Neither event involves a change to the organization's settings. Differences of this kind surface between calls to the Compliance API's Security posture endpoint (`GET /v1/compliance/organizations/{organization_id}/security_posture`), which re-evaluates every control whenever it is called.